Leila, an engineering manager at a travel booking site, reads status updates on her phone during the commute. She is drafting a Slack request for Claude to check the dashboards each morning, and her draft says only "check the dashboards and report". She wants to compare today's post with yesterday's at a glance.

When scheduling a recurring dashboard check with Claude Tag, she should name the output format in the schedule itself, so that every post reads the same way. "One line per service" is such a format:

```text
@Claude every morning at 7, check the service dashboards and post one line per service: green, or what's off and since when.
```

Leila pastes this in the channel that receives the alerts, which must have a Monitoring connection such as Datadog, Sentry or PagerDuty.